"Add pagination to the user listing API" is the sample request that Anthropic uses in its article on the key benefits of agentic coding, meaning development in which an AI agent carries out whole tasks on its own. Given that requirement, the article says, an agent does more than suggest code snippets. It finds the relevant endpoint, analyzes the current implementation, adds pagination logic that follows the project's patterns, updates related tests and ensures the changes integrate properly with existing database queries.